On a replacement laptop, a developer for a bicycle-courier dispatch service clones the repository that defines the company's Claude Platform resources. Nothing is installed yet, nothing is signed in, and he can't recall which organization ID to supply.

The Anthropic Terraform provider (beta) has two tool requirements: Terraform 1.11 or later, and the `ant` CLI. The CLI solves both of his remaining problems:

```bash
ant auth login
ant auth status
```

Run at a terminal, `ant auth login` signs him in and saves the login in a profile, meaning a named configuration file, which the provider then uses. The output of `ant auth status` includes his organization ID. If his shell exports `ANTHROPIC_API_KEY` or `ANTHROPIC_AUTH_TOKEN`, he should `unset` it, because either variable overrides the login.